A voice-app developer, Ravi, cares about how quickly Claude answers. He has heard that a Messages request can carry a setting related to this and that the response reports it back, but his copy of the Anthropic Python SDK, version 1.14.0, shows neither.

Both arrived in version 1.15.0 of the Anthropic Python SDK, released on 2026-10-15. That release added the `speed` parameter to Messages, along with `usage.speed`, a `speed` field in the usage data. It also added `between_tools` to the thinking types listed in model capabilities, the data that describes what a model supports. Ravi needs 1.15.0 or later to work with `speed` and `usage.speed`, and any code of his that checks thinking types should allow for the value `between_tools`.